A QA lead at a furniture retailer gets a spec for single sign-on, and every check in it describes a login that succeeds. She wonders what a complete list should contain. The write-spec skill in Anthropic's product-management plugin, in the GitHub repository anthropics/knowledge-work-plugins, gives guidance on acceptance criteria, the conditions that show a requirement is met. Criteria should cover three kinds of situation: the happy path, where everything goes as planned, error cases and edge cases. They should also include negative test cases, which state what should NOT happen. The skill's own SSO checklist shows an error case sitting beside the normal flow:

```
- [ ] SSO login links to existing account if email matches
- [ ] Failed SSO attempts show a clear error message
```

Her revised list would keep the successful logins and add failures, unusual inputs and forbidden outcomes.